**What if an attestation activity from the Claude Compliance API carries an `action` my OCSF converter has no case for?**

Use the catch-all. For the Security posture activity `org_security_control_attestation_updated`, the Open Cybersecurity Schema Framework (OCSF) 1.6.0 mapping lists five `action` values: `attested`, `changed`, `renewed`, `cleared` and `lapsed`. Anything else maps to `activity_id` `99` (Other), and the formula `class_uid * 100 + activity_id` with class `3004` gives `type_uid` `300499`. This case has one extra step: set `activity_name` to the `action` value. As with any other `action`, also copy it unchanged to `unmapped.action`.